**Grand jury subpoena**

The grand jury subpoena is the one type that the `subpoena-triage` skill classifies but does not handle. This skill, from the litigation-legal plugin in Anthropic's claude-for-legal repository, treats such a subpoena as criminal and states that it falls outside the skill's scope. Claude is told to flag it for immediate escalation to criminal counsel, and the triage stops there instead of going on to the scope, burden and privilege analysis.